# How to receive raw video frames with the Zoom Video SDK for Windows

The Windows API reference in the partner-built Zoom plugin (in Anthropic's knowledge-work-plugins repository) describes a raw data path for apps that process video themselves instead of letting the SDK draw it. The path delivers frames in YUV420, a format with one luminance plane and two chrominance planes.

**Step 1: implement the delegate.** Subclass `IZoomVideoSDKRawDataPipeDelegate`. One override receives each frame, and the other reports when raw data turns on or off.

```cpp
class MyVideoRenderer : public IZoomVideoSDKRawDataPipeDelegate {
    void onRawDataFrameReceived(YUVRawDataI420* data) override {
        // Process frame
    }
    void onRawDataStatusChanged(RawDataStatus status) override {
        // Handle on/off
    }
};
```

**Step 2: subscribe through the pipe.** A user's `GetVideoPipe()` returns an `IZoomVideoSDKRawDataPipe*`. Call `subscribe(resolution, delegate)` to begin receiving frames and `unSubscribe(delegate)` to stop. The pipe's `getVideoStatus()` returns a `ZoomVideoSDKVideoStatus`, which tells you whether video is on.

**Step 3: read the frame.** Each `YUVRawDataI420` is one frame in I420 format. `GetYBuffer()` gives the luminance plane, while `GetUBuffer()` and `GetVBuffer()` give the chrominance planes, all as `char*`. The size comes from `GetStreamWidth()` and `GetStreamHeight()`, and `GetRotation()` reports 0, 90, 180 or 270. `GetTimeStamp()` supplies the frame timestamp. Reference counting uses `CanAddRef()`, `AddRef()` and `Release()`.

**The audio counterpart.** Raw sound is held in `AudioRawData`, which contains 16-bit signed PCM samples. `GetBuffer()` returns the samples and `GetBufferLen()` their size in bytes. `GetSampleRate()` gives the rate in Hz, and `GetChannelNum()` is 1 for mono or 2 for stereo.